**Q: Two things I'd love in Claude Code: a glanceable view of my context window, and a way to walk back through the edits Claude just made. Has anyone built those?**

Anthropic's sample mods cover both. A mod is a plugin that changes how Claude Code looks and behaves.

* `token-weather` draws a forecast of your context window above the prompt.
* `replay-theater` adds a `/replay` command that steps through the file edits Claude made in the last turn.

You'll find them in the `claude-code/mods` directory of the `anthropics/claude-code-playground` GitHub repository. They're shared as they are, without support, and they run with your permissions, so list a sample's hooks (its event handlers) and calls before you load it.